**I've been writing code professionally for years. Is Lazy AI aimed only at beginners?**

No. Lazy AI, a Claude-powered platform that builds web applications from conversational prompts, set out to serve two groups, according to Anthropic's case study on the company. One aim was to open web development to new audiences, since professional web development traditionally often required formal training and coding experience. The other aim concerned experienced developers: by automating complex tasks such as cloud deployment and code generation, Lazy AI intended to let them focus on more complex, high-value tasks.